The Product Management plugin for Claude Cowork helps product managers write feature specs, plan roadmaps and synthesize user research faster. It also supports keeping stakeholders updated and staying ahead of the competitive landscape. The plugin ships with `/synthesize-research` and other discovery skills, which come already structured to cluster raw signal into themes and rank those themes. They serve as a starting point for work such as summarizing customer feedback.